Only a `name` and a `model` must be supplied to define an agent on Anthropic's hosted agent harness. A developer may add a system prompt through `system`, tools through `tools`, MCP servers through `mcp_servers`, skills through `skills` and a multiagent roster through `multiagent`, along with `description` and `metadata`. These make up the config fields of the Agent primitive in Claude Managed Agents.